A kitchen-renovation estimator was sketched as one request in, one answer out. Then contractors asked to change the countertop material while the agent was still pricing, and to stop a run aimed at the wrong room. Claude Managed Agents (beta) fits these needs because its communication is event-based and runs in two directions: the application sends events to the agent, and the session sends events back.

The estimator opens a stream to follow the session and show responses. It sends events to interrupt or redirect the session while it runs, and it answers when the session pauses for input. In the Python SDK, `client.beta.sessions.events.stream(session.id)` receives events and `client.beta.sessions.events.send(session.id, events=[...])` sends them. The stream should be opened before sending, because it delivers only events emitted after it opens.